**Q: When I bring my own AWS KMS key to Claude, what exactly does it cover: a project, a team, or the whole company?**

The scope of customer-managed encryption keys (CMEK) depends on the product. Claude Platform works per workspace: you select one workspace on the Data retention page of the Claude Console and attach the AWS KMS key to it. Claude Enterprise works per organization: the key covers the entire organization, and only one key can be added, so there is no room for a second.

Settle the scope before you commit. Attaching a key to a Claude Platform workspace or adding one to a Claude Enterprise organization can't be undone.